Liam wrote a small report of the attachments that staff give Claude in Word. Some rows have an identifier that starts with `local_`, and others have no identifier, so he suspects his parser is broken.

The parser is fine. Claude for M365 sends one `file.upload` span per uploaded file to a custom OpenTelemetry collector, an option for Claude Enterprise organizations and direct-provider deployments. Each span describes the file with `file.upload.size_bytes` (file size), `file.upload.mime_type` (MIME type), `file.upload.success` (Boolean) and `file.upload.file_id`.

That last attribute has three cases:

* Ordinarily it is the Anthropic Files API identifier.
* When the file stays in the add-in instead, it is `local_` followed by a random UUID.
* When the upload fails, it is absent.

Liam's report should treat the ID as optional and read `file.upload.success` for the rows without one.